Soo-ah, a developer at a game studio, has a script that fetches team spending from a slow internal service and launches a helper process in the background. She wants to reuse it to print text above the message box, and she assumes it can take a flag, run as an administrator and wait as long as needed.

For the status line in Claude Desktop on third-party (3P), set with `sessionStatusLine` on version 4.4212.0 or later, those assumptions fail. Claude Desktop starts the program with no arguments and no window, as the user who runs Claude Desktop, so it has that user's access. The time limit is 10 seconds, after which Claude Desktop stops the program and anything it started, including her helper. Soo-ah rewrites the script to need no flags and to finish well within 10 seconds.